Upgrading the MCP tunnel stack in Claude Enterprise leaves any digests that you pinned unchanged. This matters when your images were built for a forward proxy, since that build includes pinning digests. Ahead of every upgrade, build again on top of the new release and pin the resulting digests. The work to redo is limited to the five steps titled "Add the forward proxy's CA to the images."